Tempted to insert fake events whenever live security results have no counterpart in the log, a developer at a catering marketplace needs a safer habit.

The Security posture daily check, which uses the Claude Platform Compliance API, uses placeholders: stand-in records kept apart from stored activities. Two Look into cases follow the placeholder rules instead of the usual second-run wait:

- The response shows an `attestation`, but the store has no activity for the control, or every one is older than `attested_at`.
- `status` is `failed` with a `null` `current_value`, and the newest stored activity is missing or its value is not `control_failed`. The store lacks an attestation as Failed; act once when `status` leaves `failed`.

Read the Activity Feed again, then store and flag the placeholder only if nothing arrives within 15 days. On your first run, store it at once, with no review.